**Approving is broad, executing is narrow in a Managed Agents client**

Imagine that an agent pauses an MCP call, a built-in call and a custom call, all awaiting approval. The Python reference loop for Claude Managed Agents (beta; Python 3.11 or later, `anthropic` 2.19.0 or later) prompts for each and answers all three with one event shape: `user.tool_confirmation`, carrying the call's `id` in `tool_use_id`. After an allow, it does nothing more for the `agent.mcp_tool_use` and `agent.tool_use` calls. The only tool that it executes in its own process is the one that arrived as `agent.custom_tool_use`, once that call's state is `allow`.